**Running your code when an agent does something**

Developers often want their own logic to run at a specific moment in an agent's work, for instance when the agent calls a tool or when its execution comes to a stop. In the Claude Agent SDK, the mechanism for this is the hook. A hook is a callback function tied to an agent event, and it gives your program a place to step in and change the agent's behavior at those key points.